The lockout list in the morning-plant-pulse skill of Claude for Manufacturing names machines to lock out, and certain words in the records put a machine on it. A stop, maintenance order or diagnosis record saying the machine seized is enough. "Crash" and "locked up" also count on orders and diagnoses. Those words, along with "jam", "stuck", "froze" and "locked", count on an open repair order, an open stop or a stop of an hour or more. Columns that name a line, cell, site, customer or product, and bare part numbers, are searched only for "seized".